**Calling List API Keys with curl**

List API Keys, the Claude API endpoint at `GET /v1/organizations/api_keys`, can be called from a shell with curl. The command below sends two headers: `anthropic-version` with the value `2026-10-21`, and `Authorization` with a Bearer credential read from the `ANTHROPIC_API_KEY` environment variable. For this endpoint, `anthropic-version` is an optional string header.

```bash
curl https://api.anthropic.com/v1/organizations/api_keys \
    -H 'anthropic-version: 2026-10-21' \
    -H "Authorization: Bearer $ANTHROPIC_API_KEY"
```